A technical writer helping with a Claude Code plugin drafted each of the agent's example situations as a little dialogue, thinking a sample conversation would be the clearest illustration.

The triggering guide in the agent-development skill of Anthropic's plugin-dev plugin, "Agent Triggering: Best Practices", says not to do this. A scenario body, the text after a bullet's bold name in the "When to invoke" section, should describe what happens and what the agent should do in third-person prose with no quoted utterances. The guide marks this transcript shape as bad, because it mixes a turn-marker shape into the agent file:

```
user: "Can you check if everything looks good?"
assistant: "I'll use the reviewer agent..."
```

Its good version reads: "The user has just implemented a feature (often spanning several files) and asks whether everything looks good. Run a review of the recent diff and report findings."